A research meteorologist runs a Cowork task in Claude Desktop on her Mac to pull sensor readings, and the tools cannot reach the data server. The network team tells her that the server has no IPv4 address at all.

Her Claude for Government administrator should look at "IPv6 in the sandbox". Release 2026.09.10.1 added this setting under Config > Access and models at the tenant, organization, and group levels, off by default. When it is on, Claude Desktop on macOS and Windows lets tools in its sandbox reach IPv6-only hosts during Cowork tasks.

The administrator can turn it on for her group. One condition came with the release: the setting takes effect once a Claude Desktop release that supports it is available.